**Q: How many tools does Scribe MCP have, and what's there besides the document and activity ones?**

Scribe MCP, which connects Claude to Scribe through the Claude marketplace, lists 11 tools in total. Three of them fall outside the document and activity groups: `list_teams`, `list_team_folders` and `send_feedback_to_scribe`. The other eight are five document tools (`search_documents`, `list_all_documents`, `read_document`, `show_document` and `update_document_sharing`) and three activity tools (`search_my_activity`, `read_activity_steps` and `create_scribe_from_activity`). As for teams, Scribe MCP respects your existing Scribe permissions, so Claude only sees the teams that are visible to you, and the same limit applies to documents and workflows.